**I added `"onFailure": "block"` to my Bash `PreToolUse` hook in Claude Code. How can I check that it really works before I rely on it?**

Break the hook deliberately. Leave its script missing, then ask Claude to run a Bash command such as `ls`. Claude Code (v2.1.295 or later) should block the call. For a hook that runs a missing `check-command.js` with `node`, the error looks like this, with node's output trimmed to one line:

```text
PreToolUse:Bash hook error: [node ${CLAUDE_PROJECT_DIR}/.claude/hooks/check-command.js]: failed; blocking because onFailure is "block"
Error: Cannot find module '/path/to/project/.claude/hooks/check-command.js'
```

If the hook timed out, the message has `timed out` where `failed` appears. For comparison, remove `onFailure`: the missing script then becomes a non-blocking error, and `ls` runs.